**The `transparency_log_keys` response**

`transparency_log_keys` is the fixed `type` value of the JSON object holding the verifier key set of an Access Transparency transparency log (beta). The other top-level fields are `origin` and `log_keys`. The Compliance API returns the object for this request:

```bash
curl --fail-with-body -sS \
  "https://api.anthropic.com/v1/compliance/transparency_log/keys" \
  -H "x-api-key: $ANTHROPIC_COMPLIANCE_ACCESS_KEY" \
  -H "anthropic-version: 2026-10-21"
```

`origin` is merely informational. Checkpoints are compared against an origin that the organization derives on its own as `axt.anthropic.com/<organization UUID>`, never against this field.